To keep a procurement bot moving, its developer wrote a loop that sends "please continue" each time the agent stops. Sometimes that is the right input, and sometimes the agent was waiting for something else entirely.

In Claude Managed Agents, `session.status_idle` says only that the agent has stopped working and awaits input. It covers three different cases: the agent is waiting for a `user.message`; it is blocked until it gets a `user.custom_tool_result` or a `user.tool_confirmation`; or it is paused because the session's budget cap was reached. The `stop_reason` attached to the event tells which, and the blocked case shows `requires_action`. The loop should branch on `stop_reason` and send the tool result or approval when that is what is pending.

One gap remains. With async tools, a call can be waiting on the client with no idle event at all, so idleness cannot be the bot's only trigger.